**Worked example: a preflight size guard for Claude Messages requests**

An application sends Messages requests to Claude through whichever platform a customer configures. A small Python guard rejects oversized bodies before they leave. The dictionary keys are the application's own labels.

```python
MESSAGES_LIMIT_MB = {
    "first_party": 128,
    "claude_platform_on_aws": 32,
    "google_cloud_anthropic_managed": 32,
    "microsoft_foundry": 32,
    "google_cloud_google_managed": 30,
    "amazon_bedrock": 20,
}

def fits(platform, size_mb):
    return size_mb <= MESSAGES_LIMIT_MB[platform]
```

Take a 31 MB body. It passes for Claude Models on Google Cloud (Anthropic managed), the Anthropic-operated offering that also provides Claude Managed Agents. It fails for Claude Models on Google Cloud (Google managed), the partner-operated one, whose limit is 30 MB. One "google" key would have been a bug.

A 25 MB body fails only on Amazon Bedrock. This partner-operated AWS platform limits requests to 20 MB. It appears in documentation as Claude in Amazon Bedrock (`bedrock-mantle`) and Claude on Amazon Bedrock (`bedrock-runtime`), and it offers Claude Managed Agents as well.

The `first_party` entry is right for Messages and Token Counting only. Other first-party endpoints need their own numbers: the Files API takes 500 MB, the Message Batches API takes 256 MB, and the beta Sessions, Agents and Environments APIs take 32 MB. Exceeding a first-party limit returns a 413 `request_too_large` error.

Keep the cloud values in configuration, and refresh them from each platform's documentation.